An hour after reconfiguring a long-running Claude Platform workspace, an engineer at a furniture-retail chatbot vendor sees no record of Anthropic staff opening any data. She starts drafting a note to teammates saying that nobody has touched anything, past or present.

The record comes from Access Transparency, which turns on permanently for a workspace along with Enterprise Frontier Safeguards (EFS) and records when Anthropic personnel access covered data. Two gaps make her conclusion too strong. Access Transparency might record nothing for as much as 2 hours after it turns on, so silence at the one-hour mark proves little. And because EFS was enabled on an existing workspace that carries traffic, some requests can stay outside Access Transparency's coverage for the whole time they're kept. Her note should mention both the startup delay and the requests that may never be covered.